Strip two headers at your model gateway before it forwards calls from a self-hosted Claude Managed Agents server: those that identify a session's creator. One holds the single sign-on subject, which can be an email address, and the other holds the `issuer_url` of the creator's identity provider. With the server API key, they read `server` and `cma`. Their job is metering at your gateway, not access control, and the server itself leaves them off calls to an inference provider's own hostname. In `inference.headers`, their values are `{ from: creator_subject }` and `{ from: creator_issuer }`.